**Comparison: help desk versus business advisor at Grab**

Anthropic's case study on Grab, the Southeast Asian super-app, says the Claude-powered Merchant AI Assistant goes beyond a simple help desk and acts as a business advisor that understands each merchant's context and goals. The contrast begins with a limit of traditional support models: according to the study, they could not efficiently serve Grab's diverse merchant base and still keep advice personalized. Grab wanted enterprise-level account management, with high-quality business recommendations, open to every merchant partner whatever its size, at any hour, and across the region's markets and languages.

The Assistant's functions can be sorted into help with using the platform and advice on running the business.

| Help with the platform | Advice on the business |
|---|---|
| Guidance on navigating the GrabMerchant app and platform features | Suggestions for new menu items, based on local trends and competitor analysis |
| Detection of missing menu photos, with step-by-step guidance for adding them | Advice on effective promotional campaigns when competitors lift sales through promos |
| | Help analyzing performance data and identifying growth opportunities |

A second comparison concerns who receives the advice. The case study sets a small vendor in Bangkok beside a large restaurant chain in Jakarta. They differ in size and city, yet the study says both receive advice of the same quality, each in their preferred language. It credits this to Claude's multilingual capabilities.